Prior mistakes are worth recording so that a later run can take them into account, and the same goes for how a user likes things done, the conventions of a project, and background on the domain. Claude Managed Agents has a place for all four kinds of knowledge, one that lasts beyond a single session. It is a workspace-scoped set of text documents optimized for Claude, offered in beta under the name memory store.